**An admin forwarded me a denial from the Activity Feed and asked why our server blocked it. Where do I start?**

Start with the `reference_id` on that activity. With Inference hooks (Claude Enterprise organizations only), your AI security server answers Anthropic's requests with allow or deny verdicts, and each denial shows up in the Activity Feed as an `inference_hooks_request_denied` activity. The lookup takes two steps:

1. Read the `reference_id` from the `inference_hooks_request_denied` activity. It is the value your server returned with that denial.
2. Search your own verdict records for that same `reference_id`. The matching record is the decision behind the block.

Step two works only if your server stored each verdict together with its `reference_id` when it responded.